Tomás sells refurbished cameras, and a buyer has formally contested a payment, saying a lens arrived scratched. He suspects the buyer is right. He wants to know whether an AI assistant linked to his payments account could help him find the case, read it and concede it.

For contested payments, the PayPal MCP server in the Claude marketplace lists three dispute tools: `list_disputes`, `get_dispute` and `accept_dispute_claim`. By their names, `list_disputes` fits finding the case among his disputes, `get_dispute` fits pulling up that one case, and `accept_dispute_claim` fits conceding the buyer's claim. These are the three tools in the listing with "dispute" in their names. The PayPal MCP server is the connector that, according to its listing, enables AI agents to interact with the PayPal platform and can be added to Claude.